A skill-audit skill is a Claude skill whose job is to check other skills. (A skill is a set of instructions telling Claude how to do a specific task.) Anthropic recommends that organizations create one and have it run standard checks before a skill is approved for org-wide distribution or for inclusion in a plugin, which is a package of skills and connectors distributed to specific teams or the whole organization.